**Editing scheduled work by describing the change**

When a recurring post from Claude needs to read different material, a written description of what should be different is all it takes. The person who writes it does not have to be the one who created the schedule, because any member of the channel can do so. The new scope takes effect from the next run. This is how routines are modified in Claude Tag, where Claude is added to a channel as @Claude and repeats tasks on a schedule.